Omitting `thinking` from a Claude API request to Opus 5+ or Sonnet 5+ selects adaptive thinking, the setting otherwise written as `thinking: {type: "adaptive"}`. This call in the Anthropic Python SDK, where `client` is an SDK client, has no `thinking` argument and therefore runs adaptively on Claude Opus 5.6:

```python
with client.messages.stream(
    model="claude-opus-5-6",
    max_tokens=64000,
    messages=[{"role": "user", "content": "Compare two sorting algorithms"}]
) as stream:
    for text in stream.text_stream:
        print(text, end="", flush=True)
```

The default is stated for Opus 5+ and Sonnet 5+. On the 4.6-generation models, pass the adaptive setting explicitly.